**23 MiB: a raised publishing cap in Claude Code**

23 MiB became the largest size for a published page or file in Claude Code 2.1.348. That single figure replaced two lower ones, namely 15 MiB for files other than pages and text, and 16 MiB for pages and text files. The feature that this higher cap applies to is Claude Code's Artifact tool.